Handling Gem sequences from Claude draws on six tools. A sequence and its tokens are matched by `get_sequence` and `get_sequence_tokens`. Edits are split between `edit_sequence_enrollment` for enrollment and `edit_sequence_stages` for stages, while `save_sequence` and `archive_sequence` are named for saving and archiving. The six are listed on claude.com under the Gem MCP, which links a user's Gem recruiting data with Claude.